Anthropic's code migration process for Claude Code has a rule for failures that recur in step 6, where the ported code is tested against the original's behavior. When the same failure repeats across many tests, the fix moves upstream. The engineer amends the translation rule that produced the bug, then regenerates only the files which that rule touched. Translation rules are kept in a rulebook created in step 1.